**Q: How does an owner check the look before the brand-style skill commits it? A color swatch?**

The check is a sample page, not a swatch. In Anthropic's Small Business plugin, the brand-style skill has Claude render a small HTML artifact in the house style defined in `shared/artifact-style.md`, with the candidate brand applied. It contains a title, one stat tile, a short table and a status pill, so the owner sees the brand on real components. Claude then asks one question: "Match?" If the owner wants a change, such as "darker green" or "less cream," Claude applies it and previews again. The skill's reasoning is that this loop is cheap, while a wrong brand on every future page is not.